**I build agent systems myself. How is Lovable structured under the hood: one model doing everything, or something layered?**

It's layered. Lovable, the app-building platform, runs on an agentic architecture, and its product lead, Alexandre Pesant, described it in Anthropic's case study: "We have a harness around a main agent that can use subagents to orchestrate tasks effectively, with the right models at each step." The main agent does the reasoning about a build. It then hands smaller pieces of the work to subagents, the helper agents that it delegates to, and matches each task to the model best suited to it.